**Worked example: onboarding a new team on Claude Platform by API**

A platform engineer is asked to prepare Claude Platform for a new product team, and wants each step scripted.

She starts with people and keys. The Admin API handles organization management, including members, invites and keys, and it is usable from the SDKs and the CLI. She uses it to invite the new engineers.

Next comes a workspace for the team. She lists the existing workspaces via API to avoid a duplicate, creates a new one, and manages its members via API. An old prototype workspace turns up in the list, and she archives it the same way.

The team also wants a service account. For that she turns to the WIF Admin API, whose scope is service accounts, federation issuers and federation rules. All three are managed there, so the federation issuer and federation rule work belongs to the same part of her script.

Finally she handles tracing. The organization already has a telemetry destination for OpenTelemetry API tracing. The telemetry destinations API, an organization-level API in beta, has create, list, update, delete and test requests for destinations and their workspaces. She lists the destinations to find the existing one, brings the new workspace into its selection, and sends a test request. Her runbook marks this last step as depending on a beta API.